**Q: After the ip-legal interview finishes, where do my answers end up? I assumed it just fills in the template file inside the plugin folder.**

It doesn't write there. The cold-start-interview skill of the ip-legal plugin in anthropics/claude-for-legal writes the finished practice profile, the document describing your IP practice, to a config path:

```
~/.claude/plugins/config/claude-for-legal/ip-legal/CLAUDE.md
```

Parent directories are created if they don't exist yet. The template at `${CLAUDE_PLUGIN_ROOT}/CLAUDE.md` serves as the section scaffold, supplying the structure that the completed profile follows. For the content itself, the skill tells Claude to use the lawyer's own words where possible.